A hotel lobby kiosk shows Claude's reply to a guest on a single-line display. Its Python code passes `response.content` straight to the screen, which fills with brackets and object details where a sentence should be.

A Messages API response stores `content` as a list of blocks, and each block has a `type`. The answer sits in blocks whose type is `"text"`, so the code has to pick one out:

```python
response = client.messages.create(
    model="claude-opus-5-6",
    max_tokens=16000,
    messages=[{
        "role": "user",
        "content": [{"type": "text", "text": "Greet a guest arriving late at night."}]
    }],
)
text = next((b.text for b in response.content if b.type == "text"), "")
```

`next` returns the text of the first matching block. Its second argument, `""`, is the fallback, so the kiosk receives an empty string when the response has no text block. To show every text block, loop over `response.content` with the same type check.